Waiting until a Claude conversation has filled its context before summarizing it is the reactive way to handle context limits, and it interrupts the user at a jarring moment. The alternative is to prepare the summary of the conversation early, in the background, so that it already exists when the limit arrives and the switch to it happens at once. That proactive pattern is what the Claude Cookbook teaches in "Session memory compaction," a Python recipe for the Anthropic SDK published in January 2026.